Hoping to test Claude in her knitting-pattern assistant, a developer began sketching a small translation proxy to sit between her OpenAI-based Python code and Anthropic. The proxy is unnecessary.

Claude's OpenAI SDK compatibility layer accepts requests from an official OpenAI SDK. The client's base URL, the address that requests go to, must be the Claude API endpoint `https://api.anthropic.com/v1/`, and the model name must be a Claude model such as `claude-opus-5-6`. A Developer API key from the Claude Console replaces the OpenAI key.

```python
import os

from openai import OpenAI

client = OpenAI(
    api_key=os.environ.get("ANTHROPIC_API_KEY"),
    base_url="https://api.anthropic.com/v1/",
)

response = client.chat.completions.create(
    model="claude-opus-5-6",
    messages=[{"role": "user", "content": "Explain a cable stitch to a beginner."}],
)
```

The layer is meant primarily for testing and comparing models, so it covers her trial. For most use cases it is not considered a production-ready solution.